**In the On-Call Kit's webhook example, am I right that the proxy was granted access to only one path, and that this was on purpose?**

Yes. In the fictional incident INC-142, worked through in the deploy-rollout triage reference of Anthropic's On-Call Kit (anthropics/oncall-kit), webhook calls were being rejected with 403 because the deploy system authenticated through a forwarding proxy and the receiver saw the proxy's service identity, which had never been granted. The fix was a grant for the proxy's identity, deliberately scoped to the single webhook path. The reference is explicit about the reason for that limit: "the narrow scope is a security decision, not a convenience." Its correlation table gives the same advice in general form, which is to fix the grant for the principal that actually arrives, scoped to the one path it needs.